As more guests enter his online wine-tasting room, Henrik wants to lower the resolution of the videos already on screen. He asks whether he can simply request the same person again at a smaller size. For the Zoom Video SDK for Web, the video-rendering guide in the Zoom plugin for Claude says to detach before re-attaching when changing quality: call `detachVideo()` for the participant, then `attachVideo()` with the new level.

```javascript
await stream.detachVideo(participant.userId);
const element = await stream.attachVideo(participant.userId, quality);

const container = document.getElementById(`video-${participant.userId}`);
if (container) {
  container.innerHTML = '';
  container.appendChild(element);
}
```

The `quality` argument is a `VideoQuality` value such as `VideoQuality.Video_180P`. The guide's example also empties the container before adding the new element.